Six legacy prompts, each a clean customer support prompt with a single anti-pattern added, let Anthropic measure how such instructions affect a model upgrade. The additions were "verify twice", "be maximally thorough", a manual scratchpad, a mandatory six-step procedure, contradictory refund rules and a retired thinking setting. Every prompt ran three ways: on Opus 4.8, on Opus 5.5 with nothing altered but the model ID, and on Opus 5.5 after one pass of the claude-api skill's `/claude-api prompt-audit` command. Anthropic described this Opus 4.8 to Opus 5.5 migration test in "Reducing cost and improving performance with Claude Platform".